The night before a product launch, a marketing assistant at a furniture company worries that her email has a mistake she can no longer spot. She wants a second check, but she does not want anything in the carefully approved draft altered.

The Campaign Monitor plugin for Claude offers a pre-send audit suited to that. Campaign Monitor is the marketing platform where her campaign was built, and once it is connected to Claude she can write, "Audit my latest draft against email best practices." The audit flags issues like subject line length, missing preview text, and problems with links and images. It reports these without changing anything, so the draft stays exactly as she left it and any fixes are hers to decide on.